**I'm new to Cloud Audit Logs. Which Claude calls get logged by default on Claude Models on Google Cloud (Anthropic managed), and which don't?**

Every API route of Claude Models on Google Cloud (Anthropic managed) falls under one of two log types, and only one is on from the start.

* **Admin Activity logs** are always on. They cover the encryption key routes and some other organization-level routes.
* **Data Access logs** are off by default. They cover most routes, including messages, batches, files, skills, models, and Claude Managed Agents resources such as credential vaults.

In a project with default settings, then, a call to an encryption key route is logged, while sending a message or uploading a file is not until Data Access logs are turned on.